**When a defect in a new MCP feature cannot be fixed before release**

Suppose a new Model Context Protocol (MCP) feature has a defect in the last month before release and no safe fix can land in time. The release date holds for the remaining specification. Maintainers can instead pull the feature along with its dependent changes, as long as the situation meets the emergency criteria and a vote of the full Core Maintainer group approves it. SEP-3398, the process proposal accepted 2026-10-14, sets this removal rule as part of hard freeze.